**When plan review is bypassed in Claude Code**

A plan review built on a skill's hook, a wildcard `*` matcher, or a permission rule depends on Claude calling `ExitPlanMode`, the plan approval tool in Claude Code. That call does not happen when the plan runs from a sidebar, so users with those setups should switch the sidebar off. A hook that names the tool in its matcher at session start, from a settings file or a plugin's `hooks/hooks.json`, is treated differently: the command enters plan mode rather than opening the sidebar. The command in question is `/plan`.